`/v1/traces` is the suffix that the Claude API appends to a telemetry destination's **OTLP endpoint URL** to form the address for OpenTelemetry traces. Leave it out of the field, because the API adds it. A path prefix is allowed in the base URL, so `https://gateway.example.com/otlp` results in delivery to `https://gateway.example.com/otlp/v1/traces`. The optional **Traces endpoint URL** changes this: when it is set to a full URL such as `https://gateway.example.com/custom/traces`, the API uses that URL instead. It must have the same host as the OTLP endpoint URL.